# How to set reactions and reply splitting in the Claude Code Discord plugin

The Discord plugin for Claude Code, published in anthropics/claude-plugins-official, reads its settings from `access.json`. That file's top-level keys are `dmPolicy`, `allowFrom`, `groups`, `mentionPatterns`, `ackReaction`, `replyToMode`, `textChunkLimit` and `chunkMode`. The last four shape what the bot sends back, and each can be changed with `/discord:access set <key> <value>`.

**Step 1: choose an acknowledgment.** `ackReaction` is the reaction the bot attaches to a message on receipt, for instance "👀". An empty string switches it off:

```
/discord:access set ackReaction ""
```

**Step 2: set the split threshold.** Long replies are sent as several pieces, called chunks. `textChunkLimit` gives the size at which splitting happens. Keep it at 2000 or below, because Discord rejects any message longer than 2000 characters.

**Step 3: pick where to cut.** `chunkMode` takes one of two values. With `length`, the text is cut at the limit. With `newline`, the plugin prefers paragraph boundaries.

**Step 4: decide on threading.** `replyToMode` governs how chunked replies are threaded and accepts `first`, `all` or `off`. The default, `first`, threads only the opening chunk under the inbound message; `all` threads every chunk; `off` sends them all standalone.

After these steps the delivery part of the file might read:

```json
{
  "ackReaction": "👀",
  "replyToMode": "first",
  "textChunkLimit": 2000,
  "chunkMode": "newline"
}
```

The server re-reads the file on every inbound message, so edits apply without a restart. The exception is `DISCORD_ACCESS_MODE=static`, which pins the configuration to what was on disk at boot.